**A review checklist for agents that use message threads**

Reviewing an agent built on Claude message threads (beta)? Look for code that resends messages after a call fails before a response begins, and for code that retries an interrupted stream. Check that something catches the errors `thread_unsupported_request` and `thread_fingerprint_mismatch`. If the design calls for switching to a fallback model, or for continuing from a compaction summary alone, confirm that the agent starts that new thread itself. None of these steps happens automatically in the SDK thread helper, the component that otherwise creates and continues the thread.